Drop to single candidates, pause an hour, or move to captions with what is finished: these are the choices Claude is to put to an owner when Canva's quota is hit during a campaign. Before asking, Claude halts generation and reports how far the work got. Looping on retries, which leaves the owner blocked, appears as the bad example. The guidance is in the gotchas file of Anthropic's canva-creator skill in the small-business plugin.